An eval can gradually lose its power to show clearly which model suits a use case, and the "Picking the Right Model" workshop README attributes this to common "gotchas" in task design, harness design, metrics hygiene and grader design, with the biases of LLM judges counted under grader design. To catch them in any eval framework, the workshop's Claude Code skill `eval-audit-and-sweep` includes a checklist, the file `references/audit.md`.